"Which of our workspaces can actually use this key?" A developer at a crossword-puzzle publisher is filling in an inventory of cloud resources. The company followed Anthropic's setup steps for using its own AWS KMS key with Claude and hasn't edited the policy since. It has four workspaces, and the developer assumes that only the clue-writing workspace has access.

The correct inventory entry is all four. The key policy from Anthropic's customer-managed encryption key (CMEK) setup on AWS covers the whole Anthropic organization, so every workspace in it can use the key.

Narrower access takes an optional condition on the policy's `AllowAnthropicCMEKCrypto` statement. That condition lists the allowed workspaces by compartment ID under `kms:EncryptionContext:anthropic:compartment_uuid`, and a workspace absent from the list can't use the key. Until the publisher adds it, the policy draws no line between the four workspaces.